**Our company has a parent organization with linked child organizations. Can one key list plugins in each child?**

It can if it's the right kind of key. On `GET /v1/organizations/plugins` (List Plugins, in the Plugins API for Claude Enterprise organizations without HIPAA readiness enabled), you need a `read:org_audit` or `read:compliance_org_data` key created for all of the parent's linked organizations. Set `organization_id` to a child's UUID or `org_`-prefixed ID, and the endpoint reads that child instead of the organization the key was created in. The `read:compliance_org_data` scope works only while the Compliance API is enabled.

Any other key may pass only its own organization's ID, and a different one returns a 404. A key with no organization of its own must send `organization_id` on every request.